**How to capture raw meeting audio with the Zoom Meeting SDK for Windows**

The partner-built Zoom plugin for Claude includes a skill, `zoom-meeting-sdk-windows`, for embedding Zoom meetings in native C++ desktop applications and headless bots. Its recipe for raw audio has three parts.

First, include the audio helper header. Second, write a delegate, an object whose methods the SDK calls when audio arrives, by deriving from `IZoomSDKAudioRawDataDelegate`. Third, get the helper from `GetAudioRawdataHelper()` and subscribe the delegate.

```cpp
#include <rawdata/rawdata_audio_helper_interface.h>

class ZoomSDKAudioRawDataDelegate : public IZoomSDKAudioRawDataDelegate {
public:
    void onMixedAudioRawDataReceived(AudioRawData* data) override {
        std::ofstream pcmFile("audio.pcm", std::ios::binary | std::ios::app);
        pcmFile.write((char*)data->GetBuffer(), data->GetBufferLen());
        pcmFile.close();
    }

    void onOneWayAudioRawDataReceived(AudioRawData* data, uint32_t node_id) override {
    }
};

IZoomSDKAudioRawDataHelper* audioHelper = GetAudioRawdataHelper();
audioHelper->subscribe(new ZoomSDKAudioRawDataDelegate());
```

The first callback receives PCM audio mixed from all participants, and this version appends each buffer to the binary file `audio.pcm`. The second callback receives audio from one specific participant and is left empty here.

Subscribing is not enough if the application runs no Windows message loop. The skill explains that the SDK relies on Windows COM/messaging for its async callbacks. Unless the program calls `PeekMessage()`, the SDK's messages are queued but never retrieved or dispatched, and callbacks never execute.

Among the examples that the skill lists, GetAudioRawData subscribes to raw audio streams, and SendAudioRawData works in the opposite direction by sending custom audio as a virtual mic. Their video counterparts are GetVideoRawData, which subscribes to raw video streams, and SendVideoRawData, which sends custom video as a virtual camera. GetShareRawData captures screen share content. For newcomers, the skill recommends starting with SkeletonDemo, a minimal example that joins a meeting.